Picked the wrong image file for a live Linked billing app in the Claude Platform OAuth beta? You can still back out. After an upload or a removal on the **Appearance** tab, the Claude Console opens a dialog box, and canceling it means the logo doesn't change. To go ahead with the new logo, or with no logo, click the dialog box's **Send to review** button.